For an app to run within the Zoom Mail tab, the project needs the Zoom Apps SDK. One option is a script tag pointing at the CDN, `<script src="https://appssdk.zoom.us/sdk.js"></script>`. The other is the npm package, added with `npm install @zoom/appssdk`. Apps made this way are called Zoom Mail plugins, and both installation methods appear in `zmail-sdk.md`, a reference file of the Zoom plugin for Claude in Anthropic's knowledge-work-plugins repository.